A warehouse operations manager asked the legal team to look over a contract for new scheduling software. The lawyer has finished a long review memo, but the manager will not read it. She wants to know whether she can go ahead.

Anthropic's claude-for-legal GitHub repository addresses this gap with the stakeholder-summary skill, part of its commercial-legal plugin. The skill takes a contract review that is already complete and translates it into something a business stakeholder will actually read. Its own description says the result is not a legal memo but a two-minute answer to "can I sign this and what do I need to know."

The business owner who requested the contract has three questions: whether they can sign, what the catch is, and what they need to do. The skill turns the finished review into answers to those three.